**Quick check: the tools named on the isolved People Cloud connector's listing include payroll ones, correct?**

No. The isolved People Cloud connector for Claude lists four tools, the named operations that the connector offers to Claude, and all four names concern time off:

```
get_time_off_requests
get_time_off_summary
cancel_time_off_request
submit_time_off_request
```

Going by the names, two of them retrieve information (time off requests and a time off summary), and two take an action (cancelling a request and submitting one). The listing in the Claude marketplace does describe pay history, withholding, direct deposit splits and a payroll feature called The Guardian in its text, but none of the four listed tool names refers to those.